**Readable labels and origins for rate limits**

A site reliability engineer shows her organization's Claude rate limits on a PHP status page. She keeps a hand-written array that turns `group_type` values into friendly labels, and teammates keep asking where a workspace's limit comes from.

Two releases of the Anthropic PHP SDK address this. Version 0.50.0 (2026-09-18) added `group` to rate limits, with a `display_name` inside it, and deprecated `group_type`. Her label array can be replaced by reading `display_name` from `group`, which also moves the page off the deprecated field.

Version 0.52.0 (2026-09-28) then added `include_inherited` and `source` to workspace rate limits. These two apply to rate limits for a workspace. To use all the new names together, the status page needs 0.52.0 or later; 0.50.0 is enough if she only wants `group` and its `display_name`.